`validate-plugins/vX.Y.Z` is the name pattern for release tags of the validate-plugins GitHub Action in `anthropics/claude-plugins-community`. The tag is annotated, created with the `-a` flag and a message, and it points at the SHA of the release's merge commit on `main`. One command line creates the tag and pushes it:

```
git tag -a validate-plugins/vX.Y.Z -m "..." <SHA> && git push origin --tags
```